**Q: I'm writing a log parser. What's in a Claude apps gateway `guardrail.trace` event?**

These audit events come from Amazon Bedrock upstreams with `guardrail_trace: true` (Claude Code v2.1.314 or later on the gateway server). The top-level fields are:

- `request_id`: the request's ID
- `sub` and `email`: the developer's user ID and email
- `upstream`: the upstream the reply came from
- `action`: the guardrail's action, such as `INTERVENED`
- `filters`: the filters that fired, empty when AWS sends no filter detail

Each `filters[]` entry has `side` (`input` or `output`), `guardrail` (the guardrail's ID) and `policy`, the Bedrock policy and list, such as `contentPolicy.filters` or `sensitiveInformationPolicy.piiEntities`. An entry can also carry fields such as `action`, `name`, `type`, `confidence`, `filterStrength`, `score` and `threshold`, so treat those as optional.